**Where external user data moved on beta user profiles (Ruby SDK)**

An external user's identifier on a beta user profile is read from `external_user_details.reference_id`, and the onboarding value from `external_user_details.onboarded_at`, as of the 2026-12-07 release. They took over from `external_id` and `external_user_onboarded_at` respectively. In the same way, `programs` took the place of `trust_grants`, whose type was dropped too. The release that removed the three older fields was Anthropic Ruby SDK 2.18.0, so Ruby code upgrading past it needs the newer names.